**Claude just drafted my intent.md. Can I treat it as finished, or is there more for me to do?**

It isn't finished yet. As the originator, you read the draft and correct whatever Claude misunderstood. That step comes directly after drafting in Anthropic's AI-native SDLC playbook, where intent.md is the Markdown proto-spec that captures your idea. The playbook also has the product owner review and correct an agent-written intent.md before the commit.

The file is then committed to the intent home, the shared, version-controlled place where these documents are kept. At that point the author and the timestamp become part of the record, and the product owner picks the idea up from there.